**Sketching an architecture for two customers, A and B, who both get Enterprise Frontier Safeguards through our Amazon Bedrock account. At which level does the feature get switched on?**

At the project level. On an Enterprise Frontier Safeguards (EFS) platform, meaning a company that serves Claude to its own end customers through Bedrock, EFS is on for each end customer's Bedrock project and off for the AWS account as a whole.

Your sketch needs two parallel columns. Customer A has a user profile in your Anthropic organization, linked to project A in your AWS account. Customer B has a different user profile linked to project B. Mark EFS as on for both projects and off for the account that contains them. A third customer who uses EFS would get a third profile and a third project.